**`batch_tool` in the message log**

`batch_tool`, a developer-defined tool that lets Claude invoke multiple other tools simultaneously, changes how a conversation looks in the message log. In the Claude Academy course "Claude with Amazon Bedrock", the query asking for March 12th, 2025 + 50 days and March 12th, 2025 + 100 days produces a single call to `batch_tool` once the tool is implemented. Both date calculations sit inside that call as sub-invocations, in place of two separate tool calls.